**Q: I'm scripting Workload Identity Federation setup for Claude Platform and want client-side validation. What limits should I encode for names and token lifetime?**

Names of issuers, rules and service accounts share one constraint: 1 to 255 characters matching the pattern below, which allows lowercase letters, digits and hyphens only.

```text
^[a-z0-9-]+$
```

If you derive names from repository or team names, lowercase them and replace characters such as slashes or underscores with hyphens.

`token_lifetime_seconds` must be an integer from `60` to `86400`, which spans 1 minute to 24 hours. Its default is `3600`. Anthropic rejects an out-of-range value at request time, so `59` or `86401` fails the create or update request.